Retry-safe cursors and page tokens let a Compliance API client repeat a request that ended in a 5xx, timeout, or network error. The failure leaves the position unmoved, and a token from a successful page remains valid. Local session endpoints are the exception over long pauses. Local session messages `page` tokens expire 24 hours after the first page of a walk (one pass through the pages); after that, restart without `page`. The local session list accepts older tokens but re-evaluates them against the current retention boundary, which can skip sessions, so finish those walks within 24 hours too.